**Q: How do I get a screenshot into Claude Code? I'm in the terminal on Windows.**

Claude Code accepts images in three ways:

1. Drag the image file and drop it into the Claude Code window.
2. Copy the image and paste it into the CLI. The shortcut is `Ctrl+V`, and on Windows and WSL you can paste with `Alt+V`.
3. Tell Claude where the file is by including its path in your message:

```text
Analyze this image: /path/to/your/image.png
```

After the image is in the conversation, ask about it in plain language, for example "What does this image show?" or "Describe the UI elements in this screenshot".